Lena volunteers as webmaster for a community choir. Rehearsals are embedded in the members' page, and joining fails with an error even though she has confirmed the meeting code is right.

For join errors in the Zoom Meeting SDK for Web, the `zoom-meeting-sdk-web` skill in the partner-built Zoom plugin advises two checks: signature generation, and how the password field is spelled (`passWord` vs `password`). In Component View, the embeddable option, the field is all lowercase:

```ts
await client.join({
  signature,
  sdkKey,
  meetingNumber,
  userName,
  password,
});
```

The spelling with a capital W, `passWord`, belongs to Client View, the full-page option, so code copied from a Client View example can carry the wrong name. If Lena's field already reads `password`, the other thing to inspect is how her backend generates the signature.